An IT administrator at a wealth management firm gets two requests in one morning. An adviser wants Claude available while editing a Word document, and a manager wants Claude to find an old discussion in Teams.

These call for the two ways teams can use Claude within Microsoft 365, as described in Anthropic's guide "Claude for the financial industry." Add-ins from the Microsoft Marketplace put Claude inside Outlook, Excel, PowerPoint and Word, which answers the adviser. The Microsoft 365 connector lets Claude search and analyze content in Outlook, Teams, SharePoint and OneDrive, which answers the manager.

The connector works from chat, from Claude Cowork or from the add-ins. Outlook appears on both lists: it has an add-in, and its content is also searchable through the connector.